`extract_form_structure.py` is the script that the anthropics/skills pdf skill tells Claude to try first on a PDF without fillable fields:

```
python scripts/extract_form_structure.py <input.pdf> form_structure.json
```

The JSON file it creates has four parts. `labels` holds every text element with exact coordinates (x0, top, x1, bottom in PDF points). `lines` holds the horizontal lines that define row boundaries. `checkboxes` holds small square rectangles that are checkboxes, with center coordinates. `row_boundaries` holds row top and bottom positions calculated from the horizontal lines.